The Messages API and Claude Managed Agents are the two routes for building on Claude Platform. With the Messages API, a developer runs their own agent loop. With Claude Managed Agents, the service runs the loop, the tools and the sandbox on the developer's behalf. Both belong to Claude Platform, which offers programmatic access to the same Claude models that claude.ai and Claude Code use.